Claude Opus 5.5, set against Claude Fable 5.1 on Anthropic's SWE-bench Pro subset, cost about a fifth as much per solved task. Each model ran at its own default effort level, which is `medium` for Opus 5.5 and `high` for Fable 5.1. Their scores matched inside run-to-run noise. One caveat limits how far the result extends: both models largely saturate that subset. Its scores are also not comparable to the public SWE-bench Pro leaderboard.